**Decision guide: model, effort and thinking in Claude Code**

Lydia Hallie's article on Claude Code session efficiency, dated August 14, 2026, explains that per-token charges pay for inference, meaning the GPU or TPU time needed to run a model over the tokens. That time depends on the model, on whether a token is input or output, and on whether it was cached. The choices below bear on all three.

**Is the problem hard or ambiguous?** Choose a larger model. It does more work on both input and output tokens, and its price multiplies every other cost in the session.

**Is the work routine?** Choose a smaller model.

**How much thinking does the task need?** Thinking tokens make up a large share of a session's output tokens. The effort level, set with `/effort`, controls how much the model thinks per turn.

**Do you already know the session is grunt work?** Launch it with thinking switched off:

```
MAX_THINKING_TOKENS=0 claude
```

This applies to that one session only and sits a step below `/effort low`. It does not turn thinking off on Fable 5.

**Are you about to begin?** Decide now. Both `/model` and `/effort` keep the last selection as the default for the following session, so Hallie suggests running each once in a fresh session to see what is active.

**Are you in the middle of a conversation?** Expect a switch to cost more. Changing the model or the effort level at that point can invalidate the prompt cache, the server's saved state for the part of the request it has already seen, and token cost can rise as a result.